A board-game rules wiki ran a bulk Claude job to write quick-start guides, and a dozen entries failed. The Python developer wants the script itself to pick out the entries that were badly built, and cannot find where the failure reason is stored.

In the Anthropic Python SDK, a failed Message Batches API request has the result type `"errored"`, and its error sits two levels down, at `result.result.error.error`. The doubled `error` is intentional. When that object's `type` equals `"invalid_request_error"`, the request failed validation and has to be corrected before it is retried.

```python
needs_fixing = []
for result in client.messages.batches.results(message_batch.id):
    if result.result.type == "errored":
        api_error = result.result.error.error
        if api_error.type == "invalid_request_error":
            needs_fixing.append(result.custom_id)
```

Each `custom_id` in `needs_fixing` is the label the wiki gave a request at submission, so it points to an entry whose parameters need editing.